Email Template Design – Automations.app is a plugin listed in the Claude marketplace on claude.com. According to its listing, the plugin builds HTML email templates that are reusable and responsive. The listing names four kinds of email that these templates are meant for: newsletters, launches, ecommerce and transactional messages. The marketplace page carries an "Add to Claude" link.